Whenever Claude makes a separate working copy for a task, Emeka sees the entire monorepo checked out, including a web frontend that his API work never touches. He has been deleting folders afterward.

The Claude Code setting `worktree.sparsePaths` checks out only the directories that a task needs when Claude creates a worktree. Emeka lists them in `packages/api/.claude/settings.json`:

```json
{
  "worktree": {
    "sparsePaths": [
      ".claude",
      "packages/api",
      "packages/shared"
    ]
  }
}
```

When he starts Claude Code from `packages/api/`, the worktrees that Claude creates contain `.claude/`, `packages/api/`, `packages/shared/`, and root-level files. The unlisted `packages/web/` is left out. Because the working directory inside a worktree is the worktree root, the package's settings file does not load there, and any `Read` deny rules he wants applied must also be in the root `.claude/settings.json`.